**Q: I'm new to this. When I connect an app to Claude with a custom connector, Claude can only look at my data, not change it, correct?**

Not necessarily. A custom connector links Claude to a remote MCP (Model Context Protocol) server, which gives Claude tools it can invoke during your conversation. The server's developer decides what those tools do. They can read data from connected applications; create, modify or delete data there; and take actions on your behalf. There is a boundary: Claude can only access resources you've given the server permission to access. Within that boundary, changes are possible, so stay aware of the actions Claude is taking and make sure they have no destructive or unintended effects.